Moving Claude API OpenTelemetry export to a different host involves more than typing a new address in the Claude Console. Have the destination's header values ready, such as its authentication credentials, because they need to be re-entered. A destination with a **Traces endpoint URL** needs that field updated to the matching host or emptied. Both requirements are triggered by a host change in the **OTLP endpoint URL**.